In the S&P Global tear-sheet skill, part of a partner-built plugin in Anthropic's anthropics/financial-services repository, the calculation pass includes checks on margins and growth. Claude verifies that EBITDA Margin = EBITDA / Revenue and Gross Margin = Gross Profit / Revenue, and likewise for other margins. When a margin doesn't match the raw numbers, the computation from raw components is the one used. Year-over-year (YoY) growth is verified as (Current − Prior) / Prior, and Claude is told not to rely on pre-computed growth rates if the underlying values are available.